**Context window (Claude Code)**

The context window is the working memory for a Claude Code session. It holds conversation history, file contents, command outputs, CLAUDE.md, auto memory, loaded skills, and system instructions. It fills up as you work, until compaction, the automatic summarization of the conversation, summarizes it. To see what is using space, run:

```
/context
```